# Questions developers ask before measuring a Claude API latency change

**Someone on the team is sure about one fix. Should it be set aside for a broader investigation?**

No. The idea gets tried first, with the current setup and the changed setup timed in the same run. Comparing against an earlier timing is unreliable, because latency varies with traffic load and time of day.

**What if the fix targets the wrong part of the workload?**

That happens: the time in a Claude API task may be spent somewhere that a given change has no reach. A measured number is the way to demonstrate it. An opinion that the bottleneck lies elsewhere is not a reason to steer the person off their idea, whereas a measurement of where the time goes is something they can act on.

**One option looks very unlikely to hurt quality. How is it described before testing?**

Call it "least likely to change the answers", and say in the same breath what would verify that, such as a run of the project's eval, the tasks that check answer quality. The words "free" and "safe" claim more than is known at that stage.

**Does a good timing on one request settle the matter?**

It does not. A timing says nothing about quality, so a change timed on a single request still has to meet the eval before it counts as a win. In a project with no eval, changes remain proposals and their timings carry the label "quality not checked".

**Is there published material on this topic?**

Yes. The cookbook at https://platform.claude.com/cookbook/latency-optimization-latency-optimization is published by Anthropic under the title "Latency optimization on the Claude API".